**Agent (building with Claude)**

An agent gives Claude a goal and a set of tools, with the expectation that Claude will figure out how to complete the goal through those tools. The developer does not lay out the sequence of steps ahead of time, which is what separates an agent from a workflow, a predetermined series of calls to Claude. Any time an application supplies tools and lets Claude work out how to complete a task, that is an agent in action.